**Back from three weeks away, and every request fails**

A physics graduate student returns from a field trip, asks Claude Code to fix a plotting script, and gets `Login expired`. He retries twice and restarts his terminal, with the same result.

His stored claude.ai login has run out and Claude Code can't refresh it. He has no other credential saved, so every model request fails, with either `Login reached its time limit` or `Login expired`. The failures continue until he does one of two things: signs in again, or switches to Claude Console billing.

Signing in again takes one command at the Claude Code prompt:

```text
/login
```

The other route, Console billing, means setting `ANTHROPIC_API_KEY` to a Console key or `ANTHROPIC_PROFILE` to a signed-in profile, and then restarting Claude Code. The student wants to stay on his subscription, so `/login` is the fix that suits him.